Nadia accepts contributions from strangers on her open-source charting project. She hesitates over a workflow that gates AI-written pull requests, because it uses a trigger she associates with the danger of running a contributor's code.

The workflow is Agent Approval Check, the GitHub Action in anthropics/claude-code-action, and the trigger is `pull_request_target`. The action never checks out the pull request's branch. It reads PR metadata through the GitHub API instead. According to its README, the usual `pull_request_target` code-execution risk therefore does not apply. The example workflow matches this, with a single step and no checkout:

```yaml
steps:
  - uses: anthropics/claude-code-action/agent-approval-check@main
```

If Nadia later sets the `config_file` input, her workflow needs a checkout to read that file, and it must be of the base branch, never the PR head ref.